**OpenSSL 1.1.x and the Zoom Meeting SDK**

OpenSSL 1.1.x is the version line that the Zoom Meeting SDK needs on Linux, according to the Zoom plugin's Meeting SDK reference. Ubuntu users can obtain it by fetching the `libssl1.1` Debian package from security.ubuntu.com with `wget` and installing that file through `dpkg`. The problem these commands resolve is an incompatible OpenSSL version, which shows up as a segmentation fault on AuthSDK.

```bash
cd /tmp
wget http://security.ubuntu.com/ubuntu/pool/main/o/openssl/libssl1.1_1.1.1f-1ubuntu2.20_amd64.deb
sudo dpkg -i libssl1.1_1.1.1f-1ubuntu2.20_amd64.deb
```